**Q: Can listeners in the claude-agent-sdk-demos email-agent only fire on incoming mail? I was hoping to react when I star something, or run a job each morning.**

Incoming mail is just one of six triggers. In Anthropic's email-agent demo, a listener is a TypeScript script that reacts to an event, and the `event` field of its `config` takes one value of the `EventType` union:

```typescript
export type EventType =
 | "email_received"        // New email arrives
 | "email_sent"            // User sends an email
 | "email_starred"         // Email is starred
 | "email_archived"        // Email is archived
 | "email_labeled"         // Label added to email
 | "scheduled_time";       // Time-based (cron)
```

To react when you star a message, use `email_starred`. For the morning job, use `scheduled_time`, the cron-based event; the cron schedule itself is configured in the scheduler implementation.